**We prototyped self-hosted Claude Managed Agents on Docker Compose and are going to Kubernetes next. Does our cloud credential setup carry over?**

No, the two installs deliver a cloud provider's credential in different ways. On Docker Compose, you pass each variable and each file that the credential needs to the server.

The Kubernetes server chart passes no AWS, Google Cloud, or Azure variables, so that approach has nothing to map to. Use your cloud's workload identity there instead, which ties the credential to a service account. You create a service account with your cloud's workload identity annotation and set `server.serviceAccountName` to its name. On Azure Kubernetes Service, `server.azureWorkloadIdentity` must also be `true`.